Mechanics at a chain of bike shops query a long repair manual through a tablet app built on `claude-opus-5-6`. The manual travels in the `system` prompt of each request. While budgeting, the developer multiplied the manual's length by the number of daily questions at the normal input rate and got an alarming total.

Prompt caching on the Claude API changes that calculation, because repeated context is not charged at the full rate every time. The first request pays full cost. Subsequent requests pay much less for the cached portion only. The price of a cache read differs by model, so the budget needs the rate for the model in use rather than one universal discount.

```python
manual_text = open("manual.txt").read()

response = client.messages.create(
    model="claude-opus-5-6",
    max_tokens=16000,
    cache_control={"type": "ephemeral"},
    system=manual_text,
    messages=[{"role": "user", "content": "How do I bleed a disc brake?"}],
)
```

This Python call uses automatic caching, the simplest form.